`https://api.zoom.us/v2/zoomapp/deeplink` is the endpoint that the Zoom plugin's Hello World Zoom App calls once it has exchanged the OAuth code for tokens. The server POSTs the body `{ action: '' }` with the access token in a Bearer `Authorization` header. The response contains a deeplink, a link that opens the app in the Zoom client, and the user is redirected to it.

```javascript
const deeplink = await axios.post('https://api.zoom.us/v2/zoomapp/deeplink',
  { action: '' },
  { headers: { 'Authorization': `Bearer ${tokenResponse.data.access_token}` } }
);

res.redirect(deeplink.data.deeplink);
```